**Briefing for administrators: configuration controls added in Claude Code 2.1.69**

Version 2.1.69 of Claude Code, Anthropic's agentic coding tool, introduced several controls for people who configure it for an organization.

**Plugin trust warning.** Claude Code shows a trust warning before a plugin is installed. The new `pluginTrustMessage` entry in managed settings appends organization-specific context to that warning.

**Marketplace restrictions.** `strictKnownMarketplaces` gained `pathPattern`, which matches file and directory marketplace sources by regex. It works alongside `hostPattern` restrictions.

**Policy limits.** Fetching of policy limits, such as remote control restrictions, had applied only to Enterprise. The release extended it to Team plan OAuth users.

**Bypass permissions mode in VS Code.** The permission mode picker in VS Code began to respect `permissions.disableBypassPermissionsMode` from the effective Claude Code settings, and managed/policy settings count among these. With the value `disable`, bypass permissions mode is hidden from the picker.

**Sandboxing with a custom proxy.** The setting `sandbox.enableWeakerNetworkIsolation` is available on macOS only. It allows Go programs like `gh`, `gcloud` and `terraform` to verify TLS certificates when a custom MITM (man-in-the-middle) proxy is in use with `httpProxyPort`.

**Git instructions.** Claude's system prompt in Claude Code contains built-in commit and PR workflow instructions. Version 2.1.69 provided two ways to remove them: the `includeGitInstructions` setting and the `CLAUDE_CODE_DISABLE_GIT_INSTRUCTIONS` environment variable.